Windows rules that contain a signing certificate itself, for example a Microsoft Defender certificate indicator, need a second entry for Claude Desktop: the renewed certificate, placed alongside the old one. The app and its installer had carried that renewed certificate since v2.37337.1. On 2026-10-15, v2.42304.0 extended it to the bundled Claude Code helper, `claude.exe`.